**Runbook entry: opening traffic on the EFS workspace**

*Scope.* This entry covers an application on Claude Platform that uses Enterprise Frontier Safeguards (EFS) with a single user profile for all of its traffic. That setup applies when the operator holds the key and bucket and has answered No to the question about its end users. Use the profile with that key and bucket only.

*1. Pick the right ID.* When a user profile already has approval for the whole application, its ID is the one to deploy, including when setup produced a newer profile. For an application that had no approved profile and got one by answering **No** in the Claude Console with EFS selected, open the Console's **User profiles** page and copy the ID there. That profile is marked as non-promptable.

*2. Check the request path.* Every request goes through the workspace with EFS on and includes this header:

```
anthropic-user-profile-id: <user profile ID>
```

*3. Check the logs.* The header value is identical for all customers, so it can't show which customer a request came from. Confirm that each logged message ID has your own customer ID next to it.

*4. Confirm approval.* Hold here until Anthropic has approved the user profile. Verification comes after the approval.

*5. Verify.* Send test requests, then look in your bucket for new objects.

*6. Open traffic.* Let real traffic through once the new objects from step 5 have appeared.